**`the engine ran out of stack linking the file and its imports`**

This Claude Code reason follows a mod's name, `hooks module did not load:` and a file's name. It means code in the mod's hooks module is nested too deeply, or its chain of imports is too long, for Claude Code to load it. Look in the named file and in the files its imports reach, find the most deeply nested code and rewrite it to nest less, or shorten the import chain. If you didn't write the mod, ask its author to fix it.